**Q: When the openshell-policy project looked for OpenShell's missing OCSF JSON log, what state was the supervisor container in, and what did it think should have happened?**

In that test on NVIDIA OpenShell 0.1.2 with the docker driver, the supervisor container ran as `65534:65534` with a read-only root filesystem. Its `/var/log` was empty and owned by root. OCSF JSON export, the structured form of OpenShell's audit events, had been switched on, and no file appeared.

The project, which lives in anthropics/claude-quickstarts, named two acceptable outcomes. One was the JSONL file that OpenShell's docs describe, "written to `/var/log/openshell-ocsf.YYYY-MM-DD.log` inside the sandbox", placed on a writable path. The other was a startup error saying that export is unavailable.